**Seeing `"tool_use"` again after sending results**

You returned a result, and the next Claude API response still reports `stop_reason: "tool_use"`. Look at each `tool_use` block in it. A value like the following means that Claude's running code made the call and is waiting once more:

```json
"caller": {"type": "code_execution_20260120", "tool_id": "srvtoolu_abc123"}
```

Gather a `tool_result` for all pending programmatic calls, place them together in a single user message, send it, and inspect the next response the same way. This repeated inspection of `stop_reason` and `caller` forms the client loop of programmatic tool calling, which requires code execution tool version `code_execution_20260120` or later.